Most questions in Sam's IT helpdesk chat on Opus 5.5 are routine, but a hard one sometimes arrives mid-conversation. He raises the top-level `output_config.effort`, the Claude API setting for how thorough the model is, at that point. That change invalidates his cached messages.

On the 5.5 models, per-turn effort keeps the prompt cache. Sam leaves the top-level value at low and appends a system message with empty content and the new level. In Python, where `history` is his messages list, `hard_question` is the user's text and `extra` holds additional request arguments:

```python
history.append({"role": "system", "content": [], "output_config": {"effort": "high"}})
history.append({"role": "user", "content": hard_question})
extra = {
    "betas": ["mid-conversation-output-config-2026-07-01"],
    "output_config": {"effort": "low"},
}
```

The request carries that beta flag. This per-message form works on all 5.5 models with adaptive thinking, where the model decides how much to think. It does not work with Haiku 5.5's thinking off or Sonnet 5.5's `between_tools`.